A support dashboard for a phone repair chain shows one refund awaiting a manager's answer. The agent's session has just hit its spending limit, and several scripts sit paused because the agent has a lot of unread output. The manager wants those scripts to survive.

Order matters here. In Claude Managed Agents (beta, header `managed-agents-2026-04-01`) with async tools, a session at the cap of its session budget loses such paused scripts: the server ends them once none of that thread's calls is running or waiting on the developer's side.

To keep them, the application must raise or remove the budget before any open call on that thread gets a result. For the refund, which waits on an answer, that means changing the budget first and answering second. A budget's amount is in cents, so "500" means $5.